**Our developers keep having to sign in again to the self-hosted Claude Managed Agents server. Can the `ant` CLI refresh their tokens?**

Yes, if you add one scope. Without it, a developer whose terminal login token has expired runs `cma-server-admin login` another time:

```bash
./cma-server-admin login https://cma.example.com
```

To have the `ant` CLI renew the token instead, add `offline_access` to `login_scopes`. That field sits in the issuer entry, the block under `auth.issuers` in the server's settings file that describes your identity provider. With example scopes, the line becomes:

```yaml
login_scopes: [openid, cma-server.access, offline_access]
```